# Briefing for external contributors to the Claude Cookbooks

The Claude Cookbooks project, hosted on GitHub as anthropics/claude-cookbooks, offers code and guides for building with Claude and accepts contributions from the developer community. Its CONTRIBUTING.md states several terms that someone outside the maintainer group should know before submitting work.

**Licensing.** The project uses the MIT License. Making a contribution counts as agreement that the contribution is licensed the same way. In the guide's words: "By contributing, you agree that your contributions will be licensed under the same license as the project (MIT License)."

**Automated testing.** The repository's CI/CD, meaning the GitHub Actions workflows that check contributions automatically, does not treat every contributor alike. Testing of notebook execution is for maintainers. For everyone else the guide says: "External contributors will have limited API testing to conserve resources." Contributors are separately asked to ensure that their notebooks run from top to bottom without errors.

**Support.** A contributor with a question has two places to take it. GitHub Issues for the repository is at github.com/anthropics/claude-cookbooks/issues, and the Anthropic Discord is at anthropic.com/discord.

**Security reports.** These follow a different route from general questions. The guide says that security issues should be reported privately, and the address it gives for them is security@anthropic.com.